Coordinate rescaling on the Claude API maps the pixel positions Claude returns, which refer to the resized image it processed, back onto the original. The method starts from the pixel width and height of the uploaded image, since those determine the resized dimensions. It does not apply to PDF uploads, whose pages are rasterized server-side at dimensions the developer doesn't control. For coordinates on PDF content, rasterize the pages yourself and resize them before sending.